# Loud and quiet failures on a self-hosted Claude Managed Agents server

Monitoring that watches only for HTTP errors misses part of what can go wrong on a self-hosted Claude Managed Agents server. Sorting the cases by who finds out shows where to look.

## Reported as an error

- **Worker results with a `url` source.** Images and documents can't come back from a worker by URL, and the server rejects such a tool result with a `400` error.
- **Oversized MCP results.** Anything above 8 MiB is refused. Here the error goes to the model, which reads it in place of the tool's output.

## Easy to overlook

- **A `url` source in a user message.** The image or document loads if the server calls the Claude API without a model gateway. Under any other arrangement, only the URL reaches the model. Sending `base64`, or `text` for a document, avoids the problem.
- **Long custom tool output.** The text is cut and nothing warns you, so limit each result to what the agent needs.
- **A failed secret removal.** With a secret manager in use, a request to archive or delete a vault or credential succeeds even when the secret manager couldn't delete the secret. The evidence is a log entry for a failed removal with the credential's ID, and you delete that secret yourself. The hosted service differs, because archiving there purges secrets.
- **Missing MCP tools.** Certain failed MCP connections get no retry, and a new session may be required to restore the tools.

## Able to end the session

Large documents and search results can terminate a session, so keep them within the model's context window.